Reusing a live project risks refused requests while setup is under way, so a company offering Enterprise Frontier Safeguards (EFS) to its Claude customers on Google Cloud needs a project without production traffic. It is reserved for end customers who have EFS, a beta feature. Check with the Anthropic account team beforehand if VPC Service Controls or domain-restricted sharing is in use, or if the project is already used by another Anthropic organization of yours. In the project, your role must be Owner.